Message threads and session threads are two separate features on Claude Platform, despite the shared word. A message thread belongs to the Messages API: it is a beta feature, enabled with the `thread` parameter and the `message-threads-2026-08-12` header, that keeps a conversation on the server for a short time. Session threads are part of Claude Managed Agents, a different feature from the one that the Messages API `thread` parameter controls.